**Optional extras for the computer use and memory tools**

Two booleans, one array of maps and one nullable object can be added to the computer use tools `computer_20241022` and `computer_20250124` and to the memory tool `memory_20250818` in the Claude API beta Messages endpoint (POST `/v1/messages`). The booleans are `strict` and `defer_loading`, the array is `input_examples`, and the object is `cache_control`, which holds ephemeral cache control or null. A definition is valid with none of the four present.

```json
{"type": "computer_20250124", "name": "computer", "display_width_px": 1280, "display_height_px": 800, "cache_control": null, "strict": true}
```